**Q: I'm not technical at all. My nephew tried to explain MCP to me over dinner and I nodded along without getting it. Is there a simple way to picture it?**

Picture a USB-C port. USB-C gives electronic devices one standardized way to plug into each other. MCP, short for Model Context Protocol, plays that role for AI applications: it is a standardized way to connect them to external systems. The AI application, such as Claude or ChatGPT, is like the device, and the outside system, such as a database or a search engine, is like whatever you plug in. MCP is the common connector that both sides agree to use.